**Rules and their exceptions in the `ant` CLI**

Several behaviors of `ant`, Anthropic's command-line client for the Claude API, come as a rule with one exception attached.

| Topic | Rule | Exception |
|---|---|---|
| `--transform` on lists | Runs on each item | `--format raw` applies it to the whole page |
| Body plus flags | The flag wins | Objects: result can depend on the `ant` version |
| Sending a captured body | Here-string, `<<<"$body"` | Secret in a required field: `printf` pipe |

**Lists.** `--transform` accepts a GJSON path, an expression that picks fields out of JSON. Since it is evaluated per item, the path names fields of one resource and ignores the response envelope. This command prints the beta Managed Agents agents as JSON Lines, each cut down to `id`, `name` and `model`:

```sh
ant beta:agents list --transform '{id,name,model}' --format jsonl
```

**Merging.** A JSON or YAML body on stdin may accompany flags. For a top-level scalar or array present in both, the flag's value is the one sent. An object, for example `model` on `beta:agents create`, has no fixed winner across versions, so it is given in exactly one place.

**Secrets.** A here-string can leave the body in a temp file. When a required field carries a secret, as `auth` does on `beta:vaults:credentials create`, the form is:

```sh
printf '%s' "$body" | ant beta:vaults:credentials create ...
```

Should `ant` fail to read that piped body, it halts without sending anything.